**Q: I thought `defer_loading` was strictly a setting for the top-level `tools` array. Then I saw it inside a system message in someone's request log. Bug?**

That is valid under the Claude API beta `inline-tools-2026-09-15`. The flag has two possible homes. One is a `tools` entry, which is the right place for a tool you already know at the first request: declare it with `defer_loading: true` and show it later by reference. The other is inside the `definition` of a tool added by value, through a `tool_addition` block in an appended `role: "system"` message:

```json
{
  "type": "tool_definition",
  "definition": {
    "name": "export_report",
    "description": "Export the current report.",
    "input_schema": {"type": "object"},
    "defer_loading": true
  }
}
```

A deferred definition must never carry `cache_control`. Also keep at least one non-deferred tool in `tools`.